The MuuMuu Domain plugin from GMO Pepabo includes five tools for managing owned domains and their nameservers. Three concern the domains themselves: `list-me-domains`, `get-me-domain` and `update-me-domain`. The remaining two concern nameservers: `get-me-domain-nameservers` and `update-me-domain-nameservers`. The plugin connects to Muumuu Domain, the domain registration service that GMO Pepabo operates.